**I wrapped my Python streaming call to Claude in `except anthropic.APIError`, thinking that covers everything. A dropped connection still crashed it. What did I miss?**

`APIError` has one gap in the Python Claude SDK: a dropped stream. It catches error responses, error events in a stream, client timeouts, and connection failures before a response. A connection that drops or stalls mid-stream instead raises `httpx2.TransportError`, from `httpx2`, the HTTP library the SDK uses. Add a handler for it.

The network-related classes divide up like this:

- `APITimeoutError`: a client timeout, meaning the SDK stopped waiting.
- `APIConnectionError`: every connection failure before a response arrives, client timeouts included.
- `httpx2.TransportError`: a drop or stall once the stream is underway.

To treat timeouts differently from other connection failures, put `APITimeoutError` ahead of `APIConnectionError`.